Cloze MCP is a listing in the Claude Marketplace, published under the description "Cloze Relationship Management." The listing presents the Cloze MCP Server, which connects to a user's data in Cloze. By the listing's own account, the server lets users access that Cloze data securely and also take action on it, so its stated scope covers doing things as well as looking things up. The page includes an "Add to Claude" link.